`404` appears in the proxy log each time Claude tries a dance school's class-timetable MCP server. The developer is about to rebuild the server, assuming its tools have disappeared.

The connector URL deserves a look first. The proxy's routing to the MCP server is the third point of failure in a Claude Enterprise MCP tunnel, checked after the tunnel client's connection and the TLS handshake. Here the proxy logs one of two things: `request completed` with the server's status, or a proxy error. The proxy errors cover `421` and redirects. A `404` can mean a wrong path in the connector URL.

On Helm, with the default install name, the log comes from:

```bash
kubectl -n mcp-tunnel logs -l app.kubernetes.io/component=gateway -c mcp-proxy --prefix --tail=-1 --since=15m
```

For a research preview tunnel, this applies only on release 3.0.0 or later.